# Writing an `environment_variable` credential field by field

This walkthrough builds the JSON for a secret that an agent's code uses from a Claude Managed Agents cloud sandbox. The secret lives in a vault, the sandbox gets an opaque placeholder, and the real value is substituted when a request leaves. Self-hosted sandboxes do not support this credential type.

First confirm that the client sends the key as it is. A client that derives a request signature from the secret, as AWS SigV4 does, signs with the placeholder, and the service rejects the request. No field below fixes that.

For a client that forwards the key unchanged, the credential looks like this:

```json
{
  "display_name": "Notion API key for sandbox",
  "auth": {
    "type": "environment_variable",
    "secret_name": "NOTION_API_KEY",
    "secret_value": "ntn_your-secret-here",
    "networking": {
      "type": "limited",
      "allowed_hosts": ["api.notion.com"]
    },
    "injection_location": { "header": true, "body": false }
  }
}
```

- `display_name` is the only field outside `auth`.
- `type` is `environment_variable`.
- `secret_name` is the credential's key in the vault, and `secret_value` holds the secret.
- `networking` names the hosts for which the secret may be substituted, here only `api.notion.com`.
- `injection_location` is optional and chooses headers, body or both.

Two mistakes in the last field produce a 400. One is leaving no location enabled, for example `{ "header": false, "body": false }` on create, or an update that switches off the only active location. The other is an explicit `null`, whether for the whole object or for one of its fields, so code that serializes unset values as `null` must omit them instead.

After submitting with `client.beta.vaults.credentials.create(...)`, part of the SDK's beta namespace, inspect the response. It always reports both `header` and `body` as resolved.